Tomasz is an Owner of his logistics firm's Claude organization on a Team plan. He tries to link the company's self-hosted GitHub to Claude Code, but the corporate network blocks the browser hop that should carry him to the GitHub side and back.

Claude Code offers a manual setup for GitHub Enterprise Server (GHES) for exactly this case, where network configuration blocks the guided redirect flow. In **Organization settings > Git providers**, Tomasz clicks **Connect** (or **Add instance** if an instance is already connected) and picks **Add manually** in place of **Set up automatically**. He then creates the GitHub App on the GHES instance himself, giving it the permissions and webhook events that Claude Code requires, and enters its details in the form. He needs permission to create GitHub Apps on the instance. GHES support covers Team and Enterprise plans.